An outage or a timeout at your key management service (KMS) doesn't count as a refusal, so Claude Platform organization webhooks (beta) might report neither a failure nor a recovery for your customer-managed encryption key. Near-simultaneous failures at several organizations can cost you both reports and the emails, because Anthropic or a cloud provider might be the cause. Usage matters too: a key that no request touches might produce no `external_key.failed`, and one with no request within about a day of its last refusal might produce no `external_key.recovered`.